Elena filtered her log down to today's test session, found nothing useful, and assumed her startup customizations were fine. She maintains a Claude Code self-hosted environment for a data engineering group (public beta, Team and Enterprise plans), and its runners start cloud sessions through a `command` hook she wrote.

Her test produced no `auto mode server check` line, the entry that reports whether auto mode's server-side classifier review reached a session on Claude Code v2.1.341 or later. Her filter may have hidden the explanation. A `[runner:warn]` line containing `Claude Code started without` means the wrapper script or `command` hook dropped a variable or file descriptor that the runner passes, or started an older Claude Code. It can appear under an earlier session's ID, so Elena searches the whole log since the runner last started and follows the advice the line prints.